Anthropic's techniques for reducing Claude's hallucinations (incorrect or context-inconsistent text) fall into two tiers. The basic tier holds three strategies: allowing Claude to say "I don't know," using direct quotes for factual grounding, and verifying with citations. The advanced tier holds four: chain-of-thought verification, best-of-N verification, iterative refinement and external knowledge restriction. Together the seven cut hallucinations significantly, though they do not remove them entirely.